**Q: An `EmploymentStarted` entry in Common Room activity doesn't necessarily mean the person left the account, does it?**

You're right. The account-research skill in the Common Room plugin notes that `EmploymentStarted` entries show contacts taking new roles. When the previous role at the company being researched has no `finishedAt`, the new position may be a side role rather than a departure, so Claude is told to say which one the data shows.

These entries come from the recent-activity query that the skill runs for a full account overview. That query is a `commonroom_list_objects` call on Activity with `organizationId`, sorted by `activityTime` descending, with a limit of 15.